**The 404 returns after a successful replay**

Seeing `thread_not_found` a second time, after a replay fixed it, is possible with async tools on Claude Messages API message threads. The replacement thread may have expired, and on some threads every request carrying a later result hits this 404 error anew. The replay itself works because of the request type it uses: any result that is valid in a request without `thread` is also valid in a create request, the first request of a thread.